**Where do I see which plugins I have in Claude Code and switch them on or off?**

Open the `/plugin` panel inside a Claude Code session and go to the **Installed** tab. It lists your plugins, and for each one it offers actions to enable, disable, update, or uninstall it.

There are two ways to get there. You can run `/plugin` and press **Tab** to reach **Installed**. If you already know which change you want, run one of these commands instead, which opens the panel so you can make that change there:

```text
/plugin enable
/plugin disable
/plugin uninstall
```

A plugin is a package that adds skills, agents, hooks, and MCP servers to Claude Code.